**Q: My deck says $500M on one slide and $500,000,000 on another. I assume the ib-check-deck script knows those are the same figure?**

Yes. The `extract_numbers.py` script used by `ib-check-deck`, a skill in the Pitch Agent plugin of Anthropic's anthropics/financial-services repository, normalizes units, so $500M, $500MM and $500,000,000 are treated as one number. It also sorts values into categories such as revenue, EBITDA, multiples and margins. When the same metric category shows conflicting values on different slides, the script flags it. According to the skill, this step is "the part most likely to catch something a human missed on the fifth read-through." A mix of unit styles would still come up in Claude's own check that the deck sticks to one of $M or $MM.